`search_by_sponsor` is the pipeline analysis tool of the ClinicalTrials.gov connector for Claude. It finds all trials funded by a specific company or institution, for example "Pfizer", "NIH" or "Mayo Clinic", and the results can be filtered by condition and by phase. The tool supports pharmaceutical pipeline analysis, competitive intelligence and drug development tracking. A prompt that suits it is "What Phase 3 oncology trials is Pfizer currently running? Show their cancer pipeline".